**Can a plugin in my Claude Code marketplace require another plugin, even one that somebody else publishes?**

Yes. A marketplace is a catalog of plugins kept in a `marketplace.json` file, and each plugin has an entry in that catalog. An entry can declare dependencies on other plugins, and those dependencies can point at plugins that belong to a different marketplace as well as your own.

When a dependency specifies a version range, Claude Code resolves that range against git tags. The tags follow the `<plugin>--v<version>` convention: the plugin's name, then `--v`, then the version.